A high school physics teacher is building a practice tool in which Claude writes short programs that simulate falling objects and pendulums. He likes the idea but hesitates over one step: the programs have to be run somewhere, and he won't have read each one first. Vercel Sandbox is meant for this step. It is one of the Vercel primitives, the building blocks that Vercel's Claude Marketplace listing invites users to plug in to Claude. In the listing's words, Vercel Sandbox "gives you the confidence to run Claude-generated code quickly and securely." For the teacher's tool, Claude would generate each simulation program and Vercel Sandbox would be the place where it runs.